A Claude Enterprise user whose message was blocked by policy may find that harmless follow-up messages are blocked too. The earlier denied text is still part of the conversation, and the entire conversation is included in each new request. When the organization's AI security server, the HTTPS service that returns allow or deny verdicts, checks the full transcript, it keeps finding the same material. The fix is to take that content, along with any file that Claude would reread, out of what the app sends next. The feature behind these repeated denials is Inference hooks.